Which level of a tool result can carry a cache marker in Java? With the beta tool runner for the Claude API, which executes tools automatically when Claude calls them, the answer is currently the inner level only. The runner offers no way to put `cache_control` on the enclosing `tool_result` block. A tool that returns its output through `ofString()` therefore has to change: it builds a text block, calls `cacheControl` on that block's builder, and returns it through `BetaToolResultBlockParam.Content.ofBlocks()`.

```java
BetaTextBlockParam cachedText = BetaTextBlockParam.builder()
    .text(largeResult)
    .cacheControl(BetaCacheControlEphemeral.builder().build())
    .build();

return BetaToolResultBlockParam.Content.ofBlocks(
    List.of(BetaToolResultBlockParam.Content.Block.ofText(cachedText)));
```